The general manager of a roofing contractor runs a Monday meeting on sales, cash and margins, and he wants to know which summaries and records he could fetch by chatting instead of exporting them.

The Trussi AI plugin for Claude, connected to the Trussi roofing CRM, lists ten tools whose names begin with "get":

```
trussi_get_activity
trussi_get_collections
trussi_get_dashboard
trussi_get_leaderboard
trussi_get_marketing_channels
trussi_get_pipeline
trussi_get_profit_analysis
trussi_get_project
trussi_get_project_worksheets
trussi_get_revenue_trend
```

Their names cover activity, collections, the dashboard, the leaderboard, marketing channels, the pipeline, profit analysis, a single project, project worksheets and the revenue trend. He does not call them himself; he asks Claude in plain language, and the listing says Claude only sees data his account already allows.